`commonroom_create_object` is the tool that the contact-research skill, part of the partner-built Common Room plugin in anthropics/knowledge-work-plugins, tells Claude to use for saving a person found in Prospector. Prospector is where the skill looks up people who are not yet in the user's Common Room workspace. The call is made only if the user agrees to save the person, and Claude is to pass `prospectorContactId` when creating the contact.